**`user.message` and the sequence it sets off**

`user.message` is a user event type in Claude Managed Agents (beta). Sending a user event to a session, a running agent instance, triggers the full sequence: a sandbox is provisioned, the agent loop runs, tools execute, events stream back, and the agent goes idle by emitting `session.status_idle`. This Python SDK call sends one, given an `Anthropic()` client and an existing session:

```python
client.beta.sessions.events.send(
    session.id,
    events=[
        {
            "type": "user.message",
            "content": [
                {"type": "text", "text": "Write a script that sorts a list of names"},
            ],
        },
    ],
)
```

To receive the resulting events, open the session's event stream first and send afterward.